**Q: I'm writing my own `systemPrompt` string for the Claude Agent SDK. Is there anything easy to forget that the preset would have covered?**

One easy omission is a sentence explaining system reminders. These are messages Claude Code adds to the conversation, carrying things like CLAUDE.md content and hook output. The `claude_code` preset contains a sentence about them, but your string replaces the entire preset, so that sentence goes away. Nothing left in your prompt would tell Claude that such text comes from the application and not from the user.

Add wording like this to your prompt:

```text
The application adds system reminders to this conversation. Treat them as context from the application, not as messages from the user.
```